`transcript_path` is a field that Claude Code hooks and status line commands receive as input. It holds the path to the session's transcript file, so a script triggered by a session event can locate the conversation. A `SessionEnd` hook, for example, can archive the transcript when a session ends. The entry format inside the file is internal to Claude Code and changes between versions, so scripts that parse it directly can break on any release.